# Choosing between diff comments, `/code-review`, and Auto-fix in Claude Code Desktop

The Code tab of the Claude Desktop app offers three ways to get code corrected. The choice depends on who spots the problem and whether a pull request is open yet.

**You already see what is wrong.** Use comments in the diff view, which lists Claude's modifications file by file. Hovering over a line reveals a **+** beside the line number; click it, write the feedback, and press **Enter** to add it. When all your notes are in place, **Cmd+Enter** (macOS) or **Ctrl+Enter** (Windows) submits the whole batch. Claude applies the requests, and a new diff appears for review.

**You want Claude to look for problems before you commit.** Type this in the prompt box:

```text
/code-review
```

The findings reach the conversation when the review finishes. Local, SSH, and WSL sessions display them in a **Code review** card organized by file, and its **Apply fixes** button asks Claude to fix whichever findings remain open. Asking Claude in the prompt box to fix what the review found works in every kind of session.

**The pull request is open and CI or a reviewer objects.** Turn on **Auto-fix** from the **⋯** menu beside the pull request's title in the **Changes** card of the session details panel. Claude then fixes failing checks. In a local, SSH, or WSL session it also addresses new review comments written by someone other than you, as long as the author has push access to the repository or is a GitHub App. Pull request monitoring needs the GitHub CLI (`gh`) installed and authenticated on your machine.